**Can I attach a test key now and swap in the real one later?**

*My plan was to try customer-managed keys on Claude with a throwaway key, then detach it and put in the production one.*

That plan won't work. Attaching a customer-managed encryption key (CMEK), the key from your own AWS KMS, Google Cloud KMS, or Azure Key Vault that Anthropic uses to encrypt certain data at rest, is a lasting commitment. After it's attached, you can neither remove it nor replace it with another key. You can still rotate the key, since it stays under your control. Attach the key you intend to keep using.